Long paragraphs lose the florist who has just hired someone to set up her shop's website. She has no background in the technical terms her developer uses, and she would rather look at a drawing than read a wall of text. The eli5 skill, from the eli5 plugin in the anthropics/claude-plugins-community repository on GitHub, asks Claude for that kind of answer. Its instruction reads: "Explain like I'm someone who knows nothing about this topic, using a HTML artifact with big pictures and few words." That sentence sets both the audience and the format. The audience is a person with no knowledge of the topic. The format is an HTML artifact, meaning output written in HTML, in which the pictures are big and the words are few. She types `/eli5` followed by whichever term confused her.